**What does a failed Compliance API call look like, and what should I give support?**

*I'm new to the Claude Compliance API and writing my first error handler. What shape comes back?*

Compliance API failures use the standard Claude API error format. You get a non-2xx HTTP status code, a `request-id` response header, and a JSON body whose `error` object holds a `type` and a `message`:

```json
{
  "error": {
    "type": "permission_error",
    "message": "Missing required scopes. Got: ['read:compliance_activities'] Needed one of: ['read:compliance_user_data', 'read:org_audit']"
  }
}
```

When a problem needs escalating to support, include the value of `request-id`. That value arrives as a header, so have your handler capture it from the response headers along with the body.